**Why do Claude tool runner examples wrap results in `str()` or `JSON.stringify()`? It looks like needless ceremony.**

The wrapping is needed. In the beta tool runner of Anthropic's SDKs, a tool returns either a string or content blocks, depending on the SDK's tool signature. Structured data, such as a number or a JSON object, must be encoded as a string before it's returned. That string then becomes a single text content block.

In Python:

```python
return str(a + b)  # number
```

```python
return json.dumps({"temperature": "20°C", "condition": "Sunny"})  # object
```

In TypeScript:

```typescript
return String(input.a + input.b); // number
```

```typescript
return JSON.stringify({ temperature: "20°C", condition: "Sunny" }); // object
```

Returning the raw sum or the raw object skips that encoding step.